**No leftover key files after setting up a second tunnel host**

Any copy created just to carry the TLS files between machines must be deleted, and the copies that stay need owner `65532` with mode `0600`. This cleanup belongs to adding a Docker Compose host to a Claude Enterprise MCP tunnel. It follows the step in which the new machine gets the first host's Compose file, configuration, certificate and key. By path, those are `docker-compose.yaml`, `config/`, `data/tls.crt` and `data/tls.key`.